The API surface of Claude Platform on AWS is the Claude API itself, with paths following the pattern `/v1/{endpoint}`. Amazon Bedrock presents Claude differently, and the shape depends on the Bedrock offering. On `bedrock-mantle`, the surface is the Messages API, located at `/anthropic/v1/messages`. On `bedrock-runtime`, the surface is Bedrock Converse / InvokeModel.